**Attributing a one-shot run or split-pane teammates to a claude.ai Project**

An organization on a Claude Enterprise plan that is eligible for Project tags can group Claude Code usage by claude.ai Project. For a single `claude -p` invocation, or for teammates in split panes, the Project is supplied through the environment ahead of launch. Put the Project's ID in `CLAUDE_CODE_ATTRIBUTION_PROJECT`, then start Claude Code:

```bash
CLAUDE_CODE_ATTRIBUTION_PROJECT=4b1d7e2a-9c3f-4e8a-b6d1-2f5a7c9e0b13 claude -p "List the failing tests"
```

A `claude -p` run prints no startup line naming the Project.